The `Tab Context` footer, the tab summary that the Claude API adds to browser use tool (`browser_toolset_20260801`) results, is omitted in three cases even when a `browser_state` block listing the tabs is present. The first is any `zoom` result. The second is a result with no `text` block, unless its block reports a download event. The third is a result whose `tabs` list is empty on a call that carried no `tab_id`, since there is no tab to name.